A firewall change at Devin's university takes three weeks to approve, and the physics researchers on Windows PCs need Claude Desktop to reach their lab server now. Their connections time out because the Windows SSH program, `ssh.exe`, isn't allowed outbound.

Claude Desktop has a built-in SSH client for SSH remote sessions, and the `sshTransport` setting chooses the client. Until Devin can allow `ssh.exe`, he sets `sshTransport` to `builtin` for Windows devices only. That limit matters when a bootstrap server or the Enterprise Admin Console delivers the value, because `builtin` also switches the macOS and Linux devices that it serves. If `sshClientPath` starts with `%LOCALAPPDATA%\`, he removes it, or SSH connections fail.

The workaround is partial. The session's terminal stays blocked, because it runs `ssh.exe` with either client.